**Project coordinator** names the role Claude takes in a project, the ongoing conversation where you describe work and Claude starts a thread for each task. It is also the name of an organization setting under **Organization settings > Projects** for Team and Enterprise organizations. On a Team plan that setting can be on by default, and it can be turned off. Projects are in public beta.